The Agility CMS connector is an MCP server listed in the Claude marketplace on claude.com. It gives AI assistants authenticated access to a user's Agility instances, which run on the Agility CMS headless content management system. The listing addresses it to both developers and marketers. With the connector in place, they can model content, author pages, publish updates and manage media through natural language instead of clicking through admin screens.